**Q: Is there a ready-made worker for self-hosted Claude Managed Agents, and is it generally available? I've got a ticket to write our own queue consumer and would love to close it.**

Prebuilt workers exist, but the feature is in beta rather than generally available. In Claude Managed Agents, an environment of type `self_hosted` is served by workers running on your hosts. The prebuilt workers come in two forms: the `ant` CLI worker (the `ant beta:worker poll` and `ant beta:worker run` commands) and the helpers in the SDKs.

Beta status applies on both supported platforms, the Claude API and Claude Platform on AWS. The beta header for the feature is `managed-agents-2026-04-01`.